Back from two weeks away, a deputy general counsel at a logistics firm asks which preservation notices need action first.

The answer is the "Attention" part of the `/legal-hold --status` report in the litigation-legal plugin of Anthropic's claude-for-legal repository. The report is built from the matter log, `_log.yaml`, and sorts problems with legal holds into four lists:

- **Refresh overdue:** matters whose `next_refresh`, the date set for reaffirming the hold, is earlier than today.
- **Refresh due within 30 days.**
- **Matters active without hold issued:** high and critical risk matters come first.
- **Matters closed with hold still active:** these are listed so that release can be considered.

Between them, the lists correspond to failures that the skill names for holds: issued too late, never refreshed, never released. A place on the fourth list only prompts him to consider release.